**Q: I want to kick off a task and shut my laptop. Will Claude Cowork keep going?**

With Cowork in the cloud, yes. You can start a task on the web, in Claude Desktop, or in Claude Mobile, and Claude continues even when your computer is off. Each task runs as its own session. The exception is any task that uses files, apps, or a browser on your computer, which needs Claude Desktop open. Organizations with the HIPAA configuration applied can't use Cowork in the cloud. If you're coming from the retired Dispatch beta feature, be aware that Cowork isn't a feature-for-feature match for it.